The team behind a podcast show-notes generator is about to have Anthropic encrypt its workspace data with the team's own key. The ticket describes the change as invisible to everything else in the workspace.

That description is wrong for a customer-managed key (CMEK) on Claude Platform. Attaching a key from your own key management service has two side effects. It turns off some features, so the team should compare the features that a key disables with the ones the generator depends on. It can also turn on Access Transparency for that workspace, and Access Transparency can't be turned off.

Since the attachment itself is permanent, these checks belong before the change. Anthropic recommends first reading the parts of its customer-managed encryption keys guide that cover what changes with a key, what a key covers, and what revoking a key means.